**Q: I'm new to Zoom bots and keep seeing "JID". How does the Zoom plugin's chatbot example decide whether one is valid?**

A JID is the address-style identifier the example uses for the bot and for message recipients; the sample bot JID is `v1abc123xyz@xmpp.zoom.us`. In the chatbot example of the partner-built Zoom plugin for Claude (anthropics/knowledge-work-plugins), the `isValidJID` helper in `utils/validation.js` checks its format. The value must be a string that isn't empty after trimming, and it must match a pattern of two parts with no whitespace, joined by exactly one @ sign:

```javascript
function isValidJID(jid) {
  if (typeof jid !== 'string' || !jid.trim()) return false;
  return /^[^@\s]+@[^@\s]+$/.test(jid);
}
```